**Q: What User-Agent do MCP event webhooks send? I'd like to allowlist it.**

There is no defined value to allowlist. The MCP Events extension (SEP-3415, created 2026-10-05) does not specify a User-Agent for webhook deliveries. The proposal noted that a standard MCP user-agent format was under discussion in SEP-1336, and that webhook deliveries would follow that format if it were adopted.

Even with a standard format, web application firewall (WAF) rules SHOULD NOT rely on user-agent matching as a security control. For a cheap pre-filter, check for the headers on every delivery: `webhook-id`, `webhook-timestamp`, `webhook-signature` and `X-MCP-Subscription-Id`. The HMAC signature is what actually authenticates a delivery.